**I asked Claude in our Slack channel to open a PR. Will it show up under my GitHub name?**

No. A pull request that Claude Tag opens from a Slack channel comes from the Claude GitHub App, not from the person who tagged `@Claude`. People coming from Claude Code often expect otherwise, because Claude Code acts with your credentials. Claude Tag, Anthropic's hosted Slack app, works differently in channels: it acts with credentials of its own, service accounts that an admin provisions. When you look for the pull request on GitHub, expect the Claude GitHub App to be the author rather than your account.